Staff at a veterinary clinic group post their computer problems in the IT help channel, and they almost never mention anyone by name. A receptionist writes "the label printer won't connect" and waits. The office administrator, Priya, has been reminding people to tag the assistant, with little success.

The Claude Tag feature she needs is proactive replies. With proactive replies on, Claude replies to each new request in that request's thread without being tagged. The receptionist posts as usual, and Claude responds under her message, either with an answer from the connected IT knowledge base or with a question about a missing detail. Priya pairs this with giving Claude Tag the help channel job as a standing responsibility, an ongoing duty, so requesters do not have to include @Claude in their posts.